# Marking the last cacheable block automatically

A developer who wants the cache marker on the final cacheable block of a Claude API request can have the API place it. One optional setting at the top level of the request body, next to `messages` and `model`, puts the cache_control marker on whichever cacheable block comes last. That setting is the top-level `cache_control` parameter, and a body containing it can also be sent to the beta token counter at `POST /v1/messages/count_tokens`.